The attendance report for a yoga studio's online class shows one student twice, although she joined only once. The studio's developer suspects his code, and the likely gap is in how it treats repeats. The "Meeting Details with Event Subscription" guide in the partner-built Zoom plugin for Claude warns that webhooks, the event notifications Zoom sends to an app, may be delivered multiple times. It therefore recommends handling events idempotently. Idempotent handling means that processing the same event a second time leaves the same result as processing it once. A handler that appends a row for every `meeting.participant_joined` delivery will count a repeated delivery as another arrival. The developer changes his handler so that an event it has already recorded adds nothing new, and a duplicate delivery no longer alters the class list.